After a company-wide training day on 14 April 2026, a learning coordinator wants to see how much each Claude project was used on that one day.

Get Project Usage, the beta Claude API endpoint `GET /v1/organizations/analytics/projects`, answers this for projects in the new projects experience. It is available on a Claude Enterprise plan with an API key that has the `read:analytics` scope. The optional `date` query parameter picks the day to report. It is a UTC date written as YYYY-MM-DD and cannot be earlier than 2026-01-01.

```bash
curl -G https://api.anthropic.com/v1/organizations/analytics/projects \
    -d 'date=2026-04-14' \
    -H 'anthropic-version: 2026-10-21' \
    -H "Authorization: Bearer $ANTHROPIC_API_KEY"
```

The day follows UTC, so it may not match her office's local calendar day. She sends `date` without `starting_date`, the parameter that opens a date range, because a request uses one or the other and not both.